**Claude wrote a sentence and also asked for a click. Is the run finished?**

My agent on the Claude API's `computer_toolset_20260801` exits whenever it sees text, and tasks stop halfway.

**Answer:** Text is the wrong signal. The computer use agent loop ends when a response contains no member tool calls, meaning no `tool_use` blocks for actions such as `screenshot` or `left_click`. While such blocks are present, your application runs them, returns their results to Claude, and repeats. In Python, inside the loop:

```python
calls = [
    block for block in response.content
    if block.type == "tool_use" and block.toolset_name == "computer"
]
if not calls:
    break
```

This check counts only computer toolset calls. If you declare other tools in the same request, their calls need handling too.